**I'm filing access requests ahead of connecting our App Engine service to the Claude API through Google identity tokens. What do I need to ask for on each side?**

For Workload Identity Federation, you need one thing from Google Cloud and one from your Anthropic organization.

On Google Cloud, ask for a user-managed Google service account attached to the workload. The Compute Engine default service account doesn't satisfy this requirement, so request a dedicated one.

On the Anthropic side, ask for permission in the Claude Console to create three kinds of resources: service accounts, federation issuers, and federation rules. It also helps to know those three concepts before you begin. The same list applies to workloads on Cloud Run, Cloud Functions, Compute Engine, and GKE.